An auditor poses a scenario to the team behind a chat assistant: the bot has answered a real question, and then someone with workspace credentials sends that same session a fresh message. Would the new output land in the channel?

In Anthropic's Slack × Claude Managed Agents bridge (`managed-agents/slack` in claude-quickstarts), the route signature `slack_route_sig` is single-use for this reason. The signature, kept in session metadata, shows that the bridge created the route. A signed session can still receive another message from anyone with workspace credentials, and its next idle would post their text into the channel.

So once the bridge has delivered, or has decided it never will, it deletes `slack_route_sig` from the metadata, and later idles are refused. A retryable failure is treated differently: the signature stays in place so the retry can still verify.